Fast mode carries stable status on the Claude API, Claude Models on Google Cloud (Anthropic managed), Claude Models on Google Cloud (Google managed) and Microsoft Foundry. It is the premium-priced option for up to 2.5x higher output tokens per second. A stable platform does not imply that every supported model has fast mode there, because platform coverage varies by model. Two checks come ahead of setting the speed: whether the model has fast mode on the target platform, and whether it needs the `fast-mode-2026-02-01` beta header in Messages API requests.